The team behind a fiction-writing site has a PHP helper that prints why Claude declined a prompt. The helper runs after every Claude API call, including the ordinary successful ones, and reads the reason without checking that there is one to read.

With the Anthropic PHP SDK, the pattern is to test two things first. One check confirms that `stopReason` equals `'refusal'`, meaning the request was declined. The other confirms that `stopDetails`, the structured object describing the refusal, is not null. Only then does the code read `category` and `explanation`.

```php
if ($message->stopReason === 'refusal' && $message->stopDetails !== null) {
    echo $message->stopDetails->category;
    echo $message->stopDetails->explanation;
}
```

The first condition skips messages that ended for other reasons. The second keeps the helper from reading properties on a null value.